**Local paths in desktop tool output reach Claude**

A local file path in a computer tool's error message, or in the text the tool returns, is passed along unhidden. Both kinds of text go to Claude, truncated at 4,096 characters. To control what a failure says in a subclass of `BetaAbstractComputerToolset20260801` (beta, Python and TypeScript Claude SDKs), handle the exception within the tool and replace it with your own wording. The exception for that wording is `ToolError`, raised in Python and thrown in TypeScript.